Before submitting a batch that should return as many as 300k output tokens per response, check the model against a fixed list. Claude Haiku 5.5 qualifies, as do Claude Sonnet 4.6, Sonnet 5 and Sonnet 5.5, and Claude Opus 4.6, Opus 4.7, Opus 4.8, Opus 5 and Opus 5.5. With any of them, the larger output is available on the Message Batches API in beta, and the header that enables it is `output-300k-2026-03-24`.